**Procurement asked whether the Bedrock pricing we negotiated is what we'd pay on Claude Platform on AWS. What should I point them to?**

Point them to the pricing published specifically for Claude Platform on AWS, which includes Claude Consumption Unit rates. It appears under the Claude Platform on AWS heading of Anthropic's pricing page at platform.claude.com. Those charges are billed through AWS Marketplace, so AWS stays the invoicing party, but the channel is Marketplace instead of a native AWS service as with Amazon Bedrock.

Warn procurement that negotiated discounts and AWS Marketplace private offers don't carry over automatically between Bedrock and Claude Platform on AWS. Your Anthropic account representative sets up commercial terms for the new platform.